Why would an assistant ignore a perfectly working function? Tomás runs the software for a bike rental shop, and his assistant on the Claude Messages API has a tool labeled only "Gets data." Customers ask which bikes are free on Saturday, and the tool often goes unused.

Two parts of the tool definition, the JSON block that tells Claude a tool exists, matter here. The `name` is what Claude calls the tool by. The `description` is plain text that Tomás writes and Claude reads. Claude decides whether to make a tool call by reading the user's request and each tool's description, so "Gets data" gives it little to match against a question about Saturday. He rewrites both parts:

```json
{
  "name": "get_bike_availability",
  "description": "Returns which rental bikes are free on a given date. Use this when a customer asks what can be rented. …"
}
```

The excerpt omits `input_schema`, which lists the parameters.